**I've budgeted a sprint to add preservation records to our Access Transparency integration, which handles `anthropic_access` today. How much new code is it?**

Very little. Preservation records are `cmek_preserve` activities on the same Compliance API Activity Feed, written when Anthropic keeps content past the standard retention window. Take your human-access query and change the `activity_types[]` value from `anthropic_access` to `cmek_preserve`:

```bash
curl --fail-with-body -sS -G \
  "https://api.anthropic.com/v1/compliance/activities" \
  --data-urlencode "activity_types[]=cmek_preserve" \
  --data-urlencode "limit=50" \
  -H "x-api-key: $ANTHROPIC_COMPLIANCE_ACCESS_KEY" \
  -H "anthropic-version: 2026-10-21"
```

Parsing needs no second implementation. Both event types carry the same fields and differ only in the event type, so the parser you already have handles both.